"Act without asking" and "Auto" are two modes in Cowork that can be enabled or disabled per organization. "Act without asking" allows members to let Claude act without asking for approval. The "Auto" permission mode allows members to let Claude approve its own actions after a safety check. The Claude Compliance API records the first toggle as `org_cowork_act_without_asking_mode_enabled` or `org_cowork_act_without_asking_mode_disabled`, and the second as `org_cowork_auto_mode_enabled` or `org_cowork_auto_mode_disabled`.